An online furniture retailer's developer plans a quick experiment: put a throwaway encryption key on the workspace behind the product-description generator, see that it works, then swap in the real key next week.

That plan fails on Claude Platform on AWS. Attaching a customer-managed encryption key (CMEK), the AWS KMS key you create and control, can't be undone. Once a workspace has the key, you can't remove it and you can't replace it with another, so the throwaway key would stay on that workspace.

Pick the key you intend to keep before attaching. On the Claude Console's Data retention page, check the workspace selected in the top dropdown and the key selected under **Encryption key** before you click **Save** and **Confirm**. The workspace must have no key attached and can't be the Default Workspace.